SECURITY.md in the anthropics/claude-ai-mcp GitHub repository has an Out of Scope list with three entries, and the last reads "General Claude.ai security issues unrelated to MCP". MCP is the Model Context Protocol, whose integration in Claude.ai is the subject of the repository. The other two entries, on the MCP protocol specification and on third-party MCP servers, each name a place to report, while this entry names none.